Graceful closure, in the Model Context Protocol (MCP) specification version 2026-07-28, applies when a server ends a subscription on its own initiative, such as during shutdown. The server SHOULD answer the original `subscriptions/listen` request with a successful completion result and then close the stream:

```json
{
  "jsonrpc": "2.0",
  "id": 1,
  "result": {
    "resultType": "complete",
    "_meta": {
      "io.modelcontextprotocol/subscriptionId": 1
    }
  }
}
```

The result has no method-specific data beyond the standard result fields and subscription metadata. Its `io.modelcontextprotocol/subscriptionId` matches the `id` of the originating request.